**Q: What's the test for whether a product's look infringes a design patent?**

It is the ordinary-observer test of *Egyptian Goddess, Inc. v. Swisa, Inc.*, 543 F.3d 665 (Fed. Cir. 2008) (en banc). As the infringement-triage skill in Anthropic's claude-for-legal ip-legal plugin states it, the question is whether an ordinary observer, familiar with the prior art designs, would be deceived into thinking the accused design is the same as the patented design. The comparison is of overall ornamental appearance, not individual elements. The accused product must also appropriate the novelty that distinguishes the patented design from the prior art. That "point of novelty" survives as a guidepost inside the ordinary-observer test, not as a separate test.